Gabriel has looked after his department's Claude Code channel alone for several weeks and would like help before his next project starts. He cannot decide whom to ask. Meanwhile Noor, a mobile developer, sends him questions about the tool almost daily.

Noor is probably the right person. The Claude Code champion kit, Anthropic's guide for the engineers who share examples and answer teammates' questions about Claude Code, observes that the colleague asking the most questions is usually ready to take on the champion role. The handoff has two steps: Gabriel forwards Noor the kit, and the two of them split the channel responsibilities. The kit rates the effort as negligible. It matters because adoption that depends on one person is fragile.